**Contributor License Agreement for the Anthropic Terraform provider**

Anthropic's Contributor License Agreement (CLA) is a document that contributors to the Anthropic Terraform provider, hosted at the GitHub repository anthropics/terraform-provider-anthropic, must sign before their contribution can be accepted. Signing happens inside GitHub. The CLA bot prompts a contributor on their first pull request, and the contributor signs by replying to the bot's comment. The requirement applies once per contributor.